Short, readable setup code matters to the author of a C# workshop on building a home-energy advisor, since every line goes on a slide. After cleaning out obsolete labels, some objects set one property and others set nothing, and the author wants the briefest way to create each.

Claude's C# SDK v13, for API version `2026-10-21`, turned required one-value `Type` properties into constants that the constructor fills in. How a class is built now depends on the required properties it has left. With exactly one remaining, the class gains a constructor that accepts it. With none remaining, the class is built with empty parentheses. Two beta Managed Agents classes illustrate the cases:

```csharp
new BetaManagedAgentsTextBlock("Hello Claude!");
new BetaManagedAgentsAlwaysAllowPolicy();
```

The object-initializer form, `new BetaManagedAgentsTextBlock { Text = "Hello Claude!" }`, is valid for the text block as well.